**Frontmatter and body in `agents/summarizer.md`**

`agents/summarizer.md` is an example agent file for `ant apply`, the command in Anthropic's `ant` CLI (2.18.0 or later) that syncs Managed Agents resources from a repo. The YAML frontmatter is the agent config, and the Markdown below it is the system prompt. This config enables the `agent_toolset_20260401` toolset with an `auto` permission policy and switches off both web tools.

```markdown
---
name: Summarizer
model: claude-sonnet-5-6
tools:
  - type: agent_toolset_20260401
    default_config: {permission_policy: {type: auto}}
    configs:
      - {name: web_fetch, enabled: false}
      - {name: web_search, enabled: false}
---

You are a helpful assistant that writes concise summaries.
```